Picture a tool that sends photos of charts together with written instructions and gets a written analysis back. Images and text go in and text comes out, which is the input and output pattern of Claude Opus 4.7. Two numbers bound such a call: a context window of 1M tokens and a cap of 128K output tokens. The output cap is the limit for Claude Opus 4.7 on the synchronous Messages API.